Keyword Research by Markifact is a plugin listed in the Claude marketplace. It lets people research keywords while working in Claude, and it does this through Markifact's Keyword Research MCP. According to the plugin's listing, that MCP is what supplies the keyword data, from metrics such as search volume to ideas for new keywords. The listing appears at claude.com/marketplace/plugins/keyword-research-by-markifact.